Onboarding notes at a greenhouse-sensor company need one short entry on getting terminal access to the Claude API, which the team uses to explain odd humidity readings. The complication is the hardware: some engineers use Macs, others run Linux, and one works in Windows Subsystem for Linux (WSL).

The tool they want is the `ant` CLI, which exposes the Claude API as terminal subcommands. One install command covers macOS, Linux and WSL alike:

```bash
curl -fsSL https://platform.claude.com/install/ant.sh | sh
```

Engineers on macOS who manage their tools with Homebrew have a second route:

```bash
brew install anthropics/tap/ant
```

The notes can therefore list the curl command as the shared method for all three environments and mark the Homebrew command as the macOS alternative. Running `ant --version` afterward checks the installation in either case.